Kubernetes governance structures served as the model when the Model Context Protocol (MCP) community standardized how its groups describe themselves. Community interviews revealed needs specific to MCP, and the borrowed structures were adjusted to fit them. The result is the charter template for Working Groups and Interest Groups in SEP-2149, MCP Group Governance and Charter Template, a Final Process SEP that was created on 2025-01-15.